`DELETE /v1/memory_stores/{memory_store_id}/memories/{memory_id}` is DeleteMemory in Claude Managed Agents (beta). It deletes a single memory, which is a text document in a memory store. The operation has an optional content hash input named `expected_content_sha256`. This differs from UpdateMemory, which wraps its hash in an object:

```
"precondition": {"type": "content_sha256", "content_sha256": ...}
```

That object is accepted on update only and is not how DeleteMemory receives a hash.